**What to do when a Claude API key may be compromised**

Suspicion alone is reason enough to revoke a Claude API key at once, since anyone who uses a stolen key incurs charges on the owner's account. Revocation happens in the Claude Console after logging in. The place to go is platform.claude.com/settings/keys, the API keys page, where the affected key has a three-dots menu beside it. Clicking that menu and selecting "Delete API key" revokes the key.